**Web search in Claude can be declined in the prompt**

Web search, the feature in the Claude apps that retrieves live internet content on models such as Opus 5, Sonnet 4.6 and Haiku 5.5, responds to instructions in both directions. A user can write "Use web search" to ensure a search, and can equally tell Claude in the prompt not to use web search. Where the chat has a "Web search" toggle under the "+" button, clicking it again is another way to disable the feature. The new Claude experience has no toggle.